**`cosign verify-attestation --type slsaprovenance1` for MCP tunnel releases**

`cosign verify-attestation --type slsaprovenance1` checks the provenance of a Claude Enterprise MCP tunnel artifact, and `cosign verify` checks its signature. With cosign 3 or later, this bash or zsh script runs both on the chart and the two images:

```bash
(
  set -- \
    --certificate-identity-regexp '^https://github\.com/anthropics/(mcp-gateway|tunnel)/\.github/workflows/publish\.yml@refs/heads/main$' \
    --certificate-oidc-issuer https://token.actions.githubusercontent.com
  for REF in \
    us-docker.pkg.dev/anthropic-public-registry/charts/tunnel@<chart-digest> \
    us-docker.pkg.dev/anthropic-public-registry/images/tunnel-gateway@<gateway-digest> \
    us-docker.pkg.dev/anthropic-public-registry/images/tunnel-client@<client-digest>
  do
    cosign verify "$@" "$REF" > /dev/null &&
      cosign verify-attestation --type slsaprovenance1 "$@" "$REF" > /dev/null &&
      echo "Verified $REF" || exit 1
  done
)
```

The digests come from the MCP tunnel releases page.